**Data eligibility of the `thinking` parameter**

*Hey all, curious about something. Thinking produces extra content on top of the answer, so does enabling it push a request out of ZDR or HIPAA coverage?*

No. On the Claude Messages API (`/v1/messages`), thinking through the `thinking` parameter and adaptive thinking are both rated "Yes" for zero data retention (Legacy ZDR and the beta Enterprise Frontier Safeguards ZDR) and for HIPAA readiness.

Thinking titles, requested with `display: "titles"`, are the exception: ZDR eligible, but not HIPAA eligible. A HIPAA-enabled organization that sends their beta header, `thinking-display-titles-2026-12-01`, receives a 400 error.

Under Legacy ZDR, "Yes" applies to a Covered Model (one that otherwise requires 30-day retention) only if your organization qualifies to use that model under Legacy ZDR.